**Q: Color is my weak spot, I'm a backend person. When Claude Opus 4.6 builds the UI for my side project, what color direction can I give it without knowing any theory?**

Borrow the color line from Anthropic's sample `<frontend_aesthetics>` system prompt:

```text
- Color & Theme: Commit to a cohesive aesthetic. Use CSS variables for consistency.
Dominant colors with sharp accents outperform timid, evenly-distributed palettes. Draw
from IDE themes and cultural aesthetics for inspiration.
```

It asks for one cohesive look, kept consistent through CSS variables. It favors dominant colors punctuated by sharp accents over a cautious palette that spreads color evenly. For ideas it points Claude to IDE themes, which you already know, and to cultural aesthetics. The same prompt also lists clichéd color schemes as something to avoid, with purple gradients on white backgrounds as the particular offender.